**Q: Can Claude check a website for me every morning without my asking?**

Yes, through scheduled tasks in Claude, the feature for running a task on a schedule. When the task needs Chrome, as a job done through the Claude in Chrome extension does, set it up in the Claude Desktop app and turn on the option **Require this computer**.

Two conditions apply to a task set up this way. It runs while your computer is awake, and Claude Desktop has to be open. For a morning check, plan to have the machine awake with the app running at the scheduled time.